When Python code that uses the Anthropic Python SDK needs to stream a message, it works with a `MessageStreamManager`. That manager type is parameterized in one of two ways, with `MessageStream` or with `MessageStreamT`. A program obtains it from the Messages resource on the SDK client by calling the method named `stream`, whose signature is `client.messages.stream(*args)`.

```python
stream_manager = client.messages.stream(*args)  # a MessageStreamManager
```